**The numbers 1000 and 250 on a Claude Enterprise plan**

Two figures matter when planning how finely to divide members in Claude Enterprise. The number 1000 is a ceiling: it is the most groups one organization can hold. The number 250 is only a performance threshold. Nothing stops a person from joining more than 250 groups, though performance can slow past that point. To build the groups themselves, an organization can either add them by hand or have its identity provider supply them automatically through SCIM sync.